Customers of an online bike shop ask a support agent where their orders are. The order lookup runs on the shop's server, and the developer has been planning to send an "approved" message before each lookup, assuming every request needs one.

In Claude Managed Agents, that step is unnecessary when the call is already permitted. If the `agent.custom_tool_use` event, which announces a call to one of your own functions, has `evaluated_permission` equal to `"allow"`, the client runs the tool and returns its result with no confirmation event. In Python, with `call_tool(name, input)` written by you:

```python
if event.evaluated_permission == "allow":
    client.beta.sessions.events.send(
        session.id,
        events=[{
            "type": "user.custom_tool_result",
            "custom_tool_use_id": event.id,
            "content": [{"type": "text", "text": call_tool(event.name, event.input)}],
        }],
    )
```

Permission policies on custom tools first appear in `anthropic` 2.19.0.